**Q: I'm new to this. If I add Claude as a login option, what does my user actually see, and what comes back to me?**

A Sign in with Claude flow (in beta) has four steps:

1. The user picks Claude, either from your connector or on your login page, and signs in to Claude.
2. Claude shows an approval page with your app's name and what it is asking for. That is an identifier for the user's account, plus their email address and name if you requested them.
3. The user approves, and the browser goes back to your server.
4. Your app receives a signed ID token that carries those details.

Email and name appear only when you request them.